**Q: A downtime event is listed as "Blocked" on our morning report and it's missing from the totals. Why?**

In Claude for Manufacturing's morning-plant-pulse skill, a downtime record that came from the `breakdown-diagnosis` skill with no `safety_flagged` value is blocked. It is listed first, under "Blocked — safety status unknown," and held out of both downtime rankings (by minutes and by frequency), the totals and the pricing. The stored day record applies the same split, so the blocked record is outside every downtime figure saved there. Rows from the MES or the historian are untouched by this rule. In that same day record, `data_problems_count` equals the count of the Data problems table.